**Grouping streamed batches by message in Claude Code**

When a long assistant reply reaches a Claude Code MessageDisplay hook as several calls, one value stays constant across all of them and tells the script that the calls belong together. That value is `message_id`, a UUID such as `5b2a9c8e-1f63-4d8a-b7c4-9e0d2a6f1c3b`. Looking it up among transcript message ids won't work, because it is a different identifier from the `msg_…` id that the API uses.